**Keeping your context when you switch assistants**

Rosa runs a small landscape design business and has spent a year telling another AI assistant about her clients, her plant suppliers and how she likes proposals written. She wants to start working in Claude without explaining all of it again, and she would like a way out if she ever moves on.

Claude's memory import and export handle both directions. Importing brings memories from another AI provider into Claude. Exporting takes Claude's memory of her out, either as a backup or for migration to another service.

Imports are available on the Free, Pro, Max, Ultra, Team and Enterprise plans, on the web and in Claude Desktop. They are experimental and still in active development, so Claude may not always successfully incorporate what Rosa imports.